Preparing for an annual review, a paraplanner needs three things: what the family was told last time, whether the wills and trusts were ever signed, and last year's tax numbers in a form she can trace.

The brief built by the estate-and-tax-brief skill in Anthropic's Claude for Financial Advisors plugin gives each its own part. Since We Last Met recaps what was discussed and what has been actioned, drawn from the CRM. Document status lists the key estate documents and whether each is signed/executed, along with document-internal observations, meaning points that arise within a single document. The Prior-year tax look-back attributes each figure to the return or report it came from, and it shows rates alongside their tax dollars and income basis. She can therefore see what a rate was calculated on and which return or report to check.